**Exercise: checking a draft digest against the Field monitor prompt in Claude Managed Agents**

Field monitor, a Claude Managed Agents quickstart, comes with instructions that double as an editorial standard. Suppose a draft digest arrives with the features below. Decide whether each one follows the template's prompt, then read the verdict.

1. *A cluster titled "5 papers about o-series models".* This fails. The prompt uses that very title as its counterexample. Clusters are built around themes, not sources, and named for the claim or shift, as in "inference-time scaling beats more params for reasoning".

2. *A cluster with a one-paragraph synthesis and eight links.* Two things are wrong. A cluster cites only its 2-3 strongest sources, and it needs a "so what" line stating whether the finding changes how a builder should act today or is lab-only.

3. *A paper that confirms a known result on a new benchmark.* The prompt says "Be ruthless about signal" and classes this kind of paper as noise.

4. *A blog post on what broke after a team shipped to production.* This belongs in the digest, since the prompt counts it as signal.

5. *A three-week-old Hacker News post, with no custom window given.* The site is valid, alongside arXiv, lobste.rs and high-signal blogs (OpenAI, Anthropic, DeepMind, well-known substacks). The date is not, because the lookback window for the topic defaults to 7 days.

6. *Influential authors mentioned only inside clusters.* The prompt asks for a separate "who to follow" delta, listing the people whose posts drove the most discussion by HN points, citations and RT velocity.

7. *An undated page.* The required output is a dated digest page, written to Notion under the team's field-watch database.